Kenji is writing an internal planning tool in TypeScript. He wants an agent to break feature requests into a plan his dashboard can render, and he currently splits its prose reply on line breaks.

Structured outputs in the TypeScript Claude Agent SDK replace that parsing with validated JSON. With the Zod library, setup has four steps: define the shape with `z.object`, derive a type with `z.infer`, convert to JSON Schema, and hand it to `query()` through `outputFormat`.

```typescript
import { z } from "zod";
import { query } from "@anthropic-ai/claude-agent-sdk";

const FeaturePlan = z.object({
  feature_name: z.string(),
  summary: z.string(),
  risks: z.array(z.string())
});
type FeaturePlan = z.infer<typeof FeaturePlan>;

const schema = z.toJSONSchema(FeaturePlan, { target: "draft-7" });

const messages = query({
  prompt: "Plan how to add dark mode support to a React app.",
  options: { outputFormat: { type: "json_schema", schema } }
});
```

The `draft-7` target matters because Zod defaults to draft 2020-12, and the SDK rejects schemas declaring a version newer than draft-07.